**Giving a new model your instructions and background**

A grant writer at a wildlife charity spent months getting an older Claude model used to the organization's voice and programs. That model is being deprecated, and he dreads explaining the mission, the funders and the house style all over again to its successor.

Projects in Claude are suited to this. A project is a means of personalization that can include two things: custom instructions for Claude, and custom context. Together they can help a new model understand a user's needs and preferences and adapt to them.

The grant writer can set up a project for his proposals, write instructions such as "use plain language and lead with outcomes," and supply background on the charity as context. He then works with the newer model inside that project. Projects can be combined with memory and past-chat search, since no single strategy applies in every circumstance.